To record a browser video session built on the Zoom Video SDK for Web, the code has to run as the host, because nobody without role=1 can begin or end a recording. An app that wants to follow the recording state subscribes to the `recording-change` event and reads `payload.status`. The recording itself is controlled through the object returned by `client.getRecordingClient()`, as the Zoom plugin for Claude documents.

```javascript
client.on('recording-change', (payload) => {
  console.log('Recording status:', payload.status);
});

// Host (role=1) only
const recordingClient = client.getRecordingClient();
await recordingClient.startCloudRecording();
// later
await recordingClient.stopCloudRecording();
```